**Can I filter the org-wide chat list by project, or page backward?**

*Using the Compliance API on Claude Enterprise. I want all chats in one project across the whole organization, and a "previous page" button.*

Neither works in the organization-wide form of `GET /v1/compliance/apps/chats`, meaning a request with no `user_ids[]`. That form doesn't support backward pagination with `before_id`, and it doesn't offer the `project_ids[]` filter.

Both become available in the user-filtered form, where you pass 1–10 `user_ids[]` values. There you can page with `after_id` or `before_id` and narrow by `project_ids[]`, with results always sorted by `created_at`. The metadata for each listed chat also includes a `project_id` field, which is `null` in some responses.